**Q: Reading `usage.iterations` in PHP after a non-streaming Claude fallback: sometimes it's filled, sometimes not. What decides it?**

A: The credit token decides it. On non-streaming requests, the PHP SDK's `RefusalFallbackMiddleware` (client-side refusal fallback, beta) adds a `fallback` block only for a retry that carried a token, and in that case it also fills `usage.iterations`. A retry sent without a token gets no `fallback` block, so don't treat a missing block as proof that the original model answered.

Error handling in PHP also involves the token. When a non-streaming retry returns an error, the middleware raises it. If that error is a 400 and the retry had a token, the middleware first sends the retry once more without the token.